A network engineer at an online retailer is asked to let @Claude reach the company's package server while blocking certain other destinations. @Claude is the agent that responds when tagged in a connected chat surface, backed by remote Claude Code sessions. She needs to know what she can match a request on.

The control is the network rules of an identity profile, a named, reusable bundle of policy for @Claude. The `config-guide` skill of the claude-tag-troubleshoot plugin describes rules as ordered allow/deny entries for outbound network access, matched on host, path, and port. She writes an allow entry that matches the package server's host, path and port, and deny entries for the destinations she wants blocked. Position in the list matters, because the entries are ordered and the first matching rule wins for each request.